**Q:** Prompt wording or the effort setting: which should I change first to control how much Claude reasons? Also, which level ensures I get a thinking block?

**A:** Start with effort. It is the main control for adaptive thinking, the Claude API mode where a supported model such as Claude Opus 5.6 decides per request whether to think. Every level, from `low` through `medium`, `high` and `xhigh` to `max`, shifts both how often Claude thinks and how deeply. Prompt guidance comes second, for cases where the chosen level still yields too much or too little.

As for a guarantee, no level provides one. Even at `max`, a response can arrive without a thinking block, so write code that copes with either shape.